**How to serve widget HTML from an MCP server with the `build-mcp-app` templates**

The `build-mcp-app` skill in the `mcp-server-dev` plugin (anthropics/claude-plugins-official) treats a widget as a static HTML file with one placeholder, `/*__EXT_APPS_BUNDLE__*/`. The server fills that placeholder at startup and then registers the result as a resource.

1. Read the `@modelcontextprotocol/ext-apps/app-with-deps` bundle from disk. Its path comes from `require.resolve`, with `require` created by `createRequire(import.meta.url)`.
2. Rewrite the bundle's trailing `export{...}` statement into a `globalThis.ExtApps={...}` object. Each `local as exported` entry becomes `exported:local`.

```typescript
import { readFileSync } from "node:fs";
import { createRequire } from "node:module";
import { registerAppResource, RESOURCE_MIME_TYPE } from "@modelcontextprotocol/ext-apps/server";

const require = createRequire(import.meta.url);

const bundle = readFileSync(
  require.resolve("@modelcontextprotocol/ext-apps/app-with-deps"), "utf8",
).replace(/export\{([^}]+)\};?\s*$/, (_, body) =>
  "globalThis.ExtApps={" +
  body.split(",").map((p) => {
    const [local, exported] = p.split(" as ").map((s) => s.trim());
    return `${exported ?? local}:${local}`;
  }).join(",") + "};",
);
```

3. Read the widget file and insert the bundle where the placeholder stands.

```typescript
const pickerHtml = readFileSync("./widgets/picker.html", "utf8")
  .replace("/*__EXT_APPS_BUNDLE__*/", () => bundle);
```

4. Register the finished HTML with `registerAppResource`, using `RESOURCE_MIME_TYPE` as the MIME type. Both names are imported from `@modelcontextprotocol/ext-apps/server`.

```typescript
registerAppResource(server, "Picker", "ui://widgets/picker.html", {},
  async () => ({
    contents: [{ uri: "ui://widgets/picker.html", mimeType: RESOURCE_MIME_TYPE, text: pickerHtml }],
  }),
);
```

Steps 1 and 2 belong outside any per-widget logic. The skill's widget-templates reference advises producing the bundle once per server startup, or at build time, and reusing the same `bundle` string across all widget templates. A server with a picker, a confirm dialog and a progress bar prepares `bundle` once and uses it for all three files.